Before pointing request code at Claude Fable 5.2, search it for four behaviors: setting a thinking token budget, switching thinking off, requiring some tool call, and requiring one named tool. Each ends in a 400 error from the Messages API. Adaptive thinking is always on, which rules out `thinking: {"type": "disabled"}` and `thinking: {"type": "enabled"}` with `budget_tokens`. Forced tool use is unsupported, so an `invalid_request_error` comes back for `tool_choice: {"type": "tool", "name": "..."}` and for `tool_choice: {"type": "any"}`.